**Q: Anthropic's inbound range `160.79.104.0/23` falls inside its outbound range `160.79.104.0/21`. Is that a typo? If not, can I skip the `/23` rule since I already have the `/21`?**

The overlap is deliberate, but you can't skip the rule on that basis. A firewall rule written for one direction of traffic doesn't cover the other.

The outbound range `160.79.104.0/21` is a source of connections that Anthropic makes to your systems, so your rule for it admits incoming traffic. The inbound range `160.79.104.0/23` is a destination that your network contacts to reach the Claude API, Claude Console, and claude.ai, so it needs a rule for outgoing traffic. If your firewall restricts both directions, write rules for each.